Duplicate turns in a conversation, or an unexpected error, can result from resending old content on a Claude API message thread (beta). The API performs no check of incoming messages against the stored ones, so filtering out repeats is the client's job. Putting the prior response at the start of the request, for instance, produces an error. Limit `messages` on each continue request to what came after the response named in `previous_message_id`.